**Sub-hourly and one-time schedules in Claude Code Desktop**

A test suite that should run every 30 minutes is too frequent for the scheduled task form in Claude Code Desktop, which rejects anything more often than once per hour. The limit doesn't apply when Claude sets the schedule, so typing "run the test suite every 30 minutes" works. A single future run is possible the same way, as in "next Monday at 9am, summarize the pull requests merged since Friday." The route in both cases is to ask Claude from a local Desktop session.